`messages` is never pruned of complete blocks after a fallback in Resumable Messages (Claude API, beta, header `resumption-2026-10-08`). A fallback means that Claude refused a turn and another model took it over, leaving a `fallback` block in the `assistant` message. Every complete block goes back to the API in the form it arrived. That includes the first version of any text that the second model began again after the `fallback` block. Only the application's display drops that first version.